How long can an integration take to answer a tool call that a Claude Code `PreToolUse` hook deferred during a `claude -p` run? The deferral itself never times out, and the number of retries isn't capped. The practical limit is the session's life on disk, which is 30 days by default. After that the session is deleted by the retention sweep governed by `cleanupPeriodDays`.